If generating a Zoom API client fails, the Zoom plugin for Claude suggests four fixes in its OpenAPI reference in anthropics/knowledge-work-plugins: correct integer/string enum definitions by hand, add required fields to the generated models, validate and repair the JSON before running the generator, and write manual API calls for new endpoints. These address, in order, enum type mismatches, missing required fields, invalid syntax and outdated endpoints, which are the known issues in Zoom's OpenAPI specs.